**`data_residency` in the `anthropic_beta_workspace` data source**

`data_residency` is a read-only nested block on the `anthropic_beta_workspace` data source of the Anthropic Terraform provider (`anthropics/anthropic`, in public beta). It reports a Workspace's data residency configuration through three attributes: `allowed_inference_geos` is a List of String, while `default_inference_geo` and `workspace_geo` are each a String. None of the three is set in the data block, which requires only `workspace_id`.

```hcl
data "anthropic_beta_workspace" "example" {
  workspace_id = var.workspace_id
}

output "residency" {
  value = data.anthropic_beta_workspace.example.data_residency
}
```